An open-source maintainer fears that strangers will install his Claude Code plugin and have no idea how to set it up. Phase 8 of `/plugin-dev:create-plugin`, the guided workflow in Anthropic's plugin-dev plugin, begins with this concern by having Claude verify that the README is complete.

The README is checked for five parts: overview, features, installation, prerequisites and usage. Further content depends on what the plugin contains. A plugin that uses MCP (Model Context Protocol) servers needs its required environment variables documented. A plugin with hooks, which are event-driven automation, needs an explanation of hook activation. A plugin with settings needs configuration templates.

The maintainer's plugin has an MCP server and no hooks, so his README needs the five parts plus the environment variables. The check serves the phase's goal of a well-documented plugin ready for distribution.